**Q: Our tool schemas are already written as JSON. How do I hand one to the Anthropic Go SDK without rewriting it as struct tags?**

Use `toolrunner.NewBetaToolFromBytes`, which creates a `BetaTool` (a tool definition plus its execution handler) from a JSON schema supplied as bytes. Its arguments are the name, the description, the schema bytes and the handler, in that order. It returns the tool and an error, so check `err`.

```go
type GetWeatherInput struct {
	City string `json:"city"`
}

weatherTool, err := toolrunner.NewBetaToolFromBytes(
	"get_weather",
	"Get current weather for a city",
	[]byte(`{
		"type": "object",
		"properties": {
			"city": {"type": "string", "description": "The city name"}
		},
		"required": ["city"]
	}`),
	func(ctx context.Context, input GetWeatherInput) (anthropic.BetaToolResultBlockParamContentUnion, error) {
		return anthropic.BetaToolResultBlockParamContentUnion{
			OfText: &anthropic.BetaTextBlockParam{Text: "Sunny in " + input.City},
		}, nil
	},
)
```

The input struct in this example carries only a `json` tag, because the schema comes from the bytes.